`anthropic-ai/sdk` and `aws/aws-sdk-php` are the two Composer packages a PHP project installs for Claude Platform on AWS, the Anthropic-operated access to Claude through AWS:

```
composer require anthropic-ai/sdk aws/aws-sdk-php
```

The client takes the region and the workspace ID as named arguments:

```php
new Anthropic\Aws\Client(awsRegion: '...', workspaceId: '...')
```

When `AWS_REGION` and `ANTHROPIC_AWS_WORKSPACE_ID` are set in the environment, the arguments can be left out and `new Anthropic\Aws\Client()` is enough.